Tomasz, a help-desk lead at a university, has three new postdocs starting on Monday. He goes looking for a fresh installer of the research app that the rest of the lab used on their laptops, and he can't find one.

The app he wants is the standalone Claude Science desktop app, and it has closed. Access ended on December 16, 2026, or January 8, 2027 for Enterprise, and Claude Science is now in Claude, which is where the postdocs should use it. Anthropic no longer offers the desktop app for download, so a mobile device management (MDM) or endpoint tool can push only copies that the organization already has. Work that existing lab members saved in the old app isn't deleted when access ends, and they can add it to Claude at claude.ai/move-claude-science.